**Code review: refusal fallback added to a Java service**

*Pull request summary: adds refusal-fallback handling to our Java client for the Claude API. The author notes that the code was ported by hand from a Python example.*

**Reviewer comment 1: where the code came from.** Please rebuild this from the Java SDK's own example. For exact syntax, the place to look is `examples/` in the repository for the language you are writing, here `https://github.com/anthropics/anthropic-sdk-java`. Translating from another SDK means guessing at names, and the SDKs spell things differently. The beta managed-agents namespace shows the kind of difference I mean:

```
Python: client.beta.agents
Java:   client.beta().agents()
Go:     client.Beta.Agents
PHP:    $client->beta->agents
```

That namespace is unrelated to fallbacks, but it shows why a line-by-line port is unreliable.

**Reviewer comment 2: the example exists in Java.** No port was needed. All Anthropic SDK repositories other than Rust carry refusal-fallback examples, also called `fallbacks` examples, in their `examples/` directory, and Java is one of them. They demonstrate client-side middleware registration, fallback state, and the server-side `fallbacks` parameter.

**Reviewer comment 3: say which approach you chose.** Your patch registers middleware, which is the client-side approach. The examples also show a server-side approach that uses the `fallbacks` parameter. Read both Java versions, then state in the description which one this service uses, so that the next maintainer knows the other was considered.

**Status:** changes requested. Redo the patch against the Java examples and request review again.